**Design note: nightly audit of workspace rate limit overrides**

*Goal.* Confirm that each workspace's overrides match what the provisioning automation expects, using Claude Platform's Rate Limits API and the Python SDK with an Admin API key in `ANTHROPIC_API_KEY`. An override is a limit stored on a workspace in place of the organization's value.

*Collecting workspace IDs.* The job calls the List Workspaces endpoint and passes `include_default=true`. Without that parameter the default workspace is not returned. For a manual run, an operator can copy IDs from Workspaces in the Claude Console.

*Fetching overrides.* Each ID goes in as the first positional argument. The SDK iterator retrieves later pages as needed.

```python
import anthropic

client = anthropic.Anthropic()

def overrides(workspace_id):
    found = {}
    for entry in client.organization.workspaces.rate_limits.list(workspace_id):
        for limit in entry.limits:
            found[(entry.group.id, limit.type)] = limit.value
    return found

print(overrides("wrkspc_01JwQvzr7rXLA5AGx3HKfFUJ"))
```

*Record layout.* A workspace entry contains `workspace_id`, `rate_limit_id`, `group`, `models`, `limits` and a `type` of `workspace_rate_limit`. The `group` object identifies the rate limit group, a shared set of limits.

*Join key.* In Anthropic's examples, the workspace entry for the "Claude Opus 5.5" group has `rate_limit_id` `rlt_01NwFawrTvAijwqn8AjKVBPS` and `group.id` `rlg_01Hq7YkP3mZ9dTwRx4cVbN2s`. These equal the `id` and `group.id` of the organization's entry for that group. The audit keys on `group.id`, which never changes and is identical across organizations.

*Interpreting gaps.* The job uses the default overrides-only response, so a key absent from `found` is reported as "inherited from organization". That wording applies both when one limiter type is missing from a listed group and when the entire group is missing.